The `resources` array of `client.beta.sessions.create()` is where an uploaded file gets attached to a Claude Managed Agents (beta) session. The upload to the Files API comes first, because the resource entry refers to the file by its `file_id`. The array sits beside `agent` and `environment_id`. In TypeScript:

```ts
const file = await client.beta.files.upload({
  file: fs.createReadStream("data.csv"),
});

const session = await client.beta.sessions.create({
  agent: agent.id,
  environment_id: envId,
  resources: [
    { type: "file", file_id: file.id, mount_path: "/data.csv" }
  ],
});
```

The agent then finds the file at `/mnt/session/uploads/data.csv`.